Negative balances and missing fiat prices are the financial issues that can surface when cost basis is calculated for an entity being onboarded into TRES Finance. Claude is instructed to review whichever of them appear during the cost basis step. That instruction belongs to Step 5 of `tres-onboarding`, the full onboarding skill in the TRES Finance plugin for Claude Code, where the calculation itself is run by the `tres-cost-basis` sub-skill.